On June 27, 2024, developers gained a way to see their API usage, billing details and rate limits inside Anthropic's Developer Console. The information arrived in three tabs, named Usage, Cost and Rate Limits. An evaluation recorded in the Claude Cookbook guide "Retrieval augmented generation" (July 2, 2024) included this release as a question, and its reference answer listed all three tab names.